**Q: Per-signal endpoints override the general one in Claude Code's OpenTelemetry setup, so I assume `OTEL_EXPORTER_OTLP_METRICS_HEADERS` wipes out my general headers for metrics. Do I have to repeat my auth header there?**

You don't, because headers work differently from endpoints and protocols. Claude Code merges a per-signal headers variable with the generic `OTEL_EXPORTER_OTLP_HEADERS` for that signal. An `Authorization=Bearer token` header in the generic variable is therefore combined with whatever you add in `OTEL_EXPORTER_OTLP_METRICS_HEADERS`, and `OTEL_EXPORTER_OTLP_LOGS_HEADERS` merges the same way for logs.

Managed machines are the exception. If an administrator set `OTEL_EXPORTER_OTLP_HEADERS` in managed settings, Claude Code v2.1.217 or later removes developer-set per-signal headers variables at startup, so yours never get merged.